**Q: I'm fairly new to background jobs. What does the Zoom plugin's recording pipeline use to line up uploads and work through them?**

It uses a Bull queue backed by Redis. The Recording Download Pipeline guide in the partner-built Zoom plugin (anthropics/knowledge-work-plugins) imports the `bull` package and creates a queue named `recording-uploads`. The Redis address comes from the `REDIS_URL` environment variable, with a placeholder URL as the fallback. The queue's `process` handler runs for each job: it reads `file`, `meetingUuid` and `topic` from `job.data` and calls `downloadWithRetry`, the guide's function that copies a Zoom recording to S3 with retries.

```javascript
const Queue = require('bull');
const recordingQueue = new Queue('recording-uploads', process.env.REDIS_URL || 'redis://YOUR_REDIS_HOST:6379');

recordingQueue.process(async (job) => {
  const { file, meetingUuid, topic } = job.data;
  return await downloadWithRetry(file, meetingUuid, topic);
});
```